Ten million cells is the limit in Google Sheets. An ordinary legal document review is not expected to hit that ceiling, but a request to grid 50,000 documents across 30 columns plus source columns is the kind that calls for a warning to the user. That instruction to Claude appears in the Google Sheets output spec of the tabular-review skill, in the corporate-legal plugin of Anthropic's claude-for-legal repository.